**Linking credential storage to your own users in Claude Managed Agents (Ruby)**

Your app knows a customer as `usr_abc123`, and you want her MCP server credentials kept in a place that you can trace back to that ID. In Claude Managed Agents (beta), that place is a vault, and the link is a `metadata` entry. The Ruby method that builds it is `client.beta.vaults.create`. Read `vault.id` from the result: it looks like `"vlt_01ABC..."`, always with the `vlt_` prefix.

```ruby
require "anthropic"

client = Anthropic::Client.new
vault = client.beta.vaults.create(display_name: "Alice", metadata: {external_user_id: "usr_abc123"})
puts vault.id
```